`regression.patch` is the file in which Stage 1 (Default Attack Surface Reduction) of the Claude Security plugin's attack-surface-analysis skill delivers its regression suite. It is one patch, placed in the stage's directory, that adds its files under a new folder, `attack-surface-regression/`. A README explains how to run the suite on the ungated install and then with the reachability gates applied. Claude is told to run nothing itself and to report every gate as unverified until the user has run the suite.